Consider a developer who already has historical revenue data in a file and wants an agent to read it while building a financial model. The file has to reach the sandbox, where the agent can read and process it. Claude Managed Agents, in beta on Claude Platform, makes this possible by letting the developer upload the file and mount it in the sandbox. The capability is known as adding files.